After reading Claude's overview of the discovery in a renovation lawsuit, Marcus Thibodeaux notices two lines that matter more than the rest. Twice the hotel owner he represents asked for extra work, and twice the contractor went ahead without a change order, the formal document that records a change in scope. The overview is too brief to build an argument on.

A follow-up prompt can ask Claude to deep-dive on one area of the record, such as violations related to change orders in a project or contract. Marcus writes:

"Zoom in on the two scope changes where they didn't issue change orders. Pull every email and document related to those requests. I need the complete story on each one: what we asked for, how they responded, and when they later cited these as causing delays."

He verifies the returned citations before filing anything.